Designing one database table for all sessions from Anthropic's Compliance API calls for some optional columns. Rows with `user.id`, email address, organization, workspace, `product_surface`, `created_at`, and `updated_at`, but no `status`, are local sessions, read from the list and retrieve endpoints. Rows with owner, organization, status, timestamps, `product_surface`, and `scheduled_task_id` come from the list endpoint for remote sessions, which run in the cloud.